A factory planner asks Claude which of two product lines is higher at one month on a dense production chart. The reply sounds certain, but the lines nearly touch there and he doubts it.

The Claude Cookbook zoom tool notebook, whose Python code sets the model to claude-fable-5, tests this situation. Its demonstration chart puts Widget-A and Widget-E roughly 8 pixels apart at month 48, next to a real crossing. Without the tool, the model confidently answered Widget-A and was wrong in 36 of 40 recorded attempts (90%).

The zoom tool crops a requested region from the full-resolution original and returns it magnified. With it, the model zoomed in repeatedly, each crop tighter than the last, and correctly answered Widget-E in 40 of 40 attempts (100%). Those counts are repeated runs of one demonstration problem, separate from any benchmark score.